**Q: Someone on my team mentioned an "Operations" plugin for Claude. I assumed it was a general tool for IT operations, like servers and incidents. Is that right?**

No, its listing describes something narrower. Operations is a plugin in the Claude marketplace, at claude.com/marketplace/plugins/operations-anthropics, and it is described as "Operational workflows: KYC document parsing and rules-grid evaluation." KYC stands for "know your customer."

The plugin includes two skills. One is kyc-doc-parse, which handles the document parsing by turning an investor or client onboarding packet into structured fields. The other is kyc-rules, which handles the rules-grid evaluation by applying the firm's KYC/AML (anti-money laundering) rules grid to the parsed record. Neither skill in the listing concerns servers or incidents.